A log line with a call ID, an operation name, and a duration in milliseconds shows where a browser agent spends its time. For the beta browser toolset, a driver subclass in Anthropic's Python SDK can produce it with your own `log`:

```python
def execute(self, context, name, input):
    started = time.monotonic()
    result = super().execute(context, name, input)
    elapsed_ms = (time.monotonic() - started) * 1000
    call_id = context.tool_use.id if context.tool_use else "-"
    log.info("%s %s %.0fms", call_id, name, elapsed_ms)
    return result
```

The TypeScript counterpart records `performance.now()`, awaits `super.execute(ctx, name, input)`, and logs `ctx.toolUse?.id ?? "-"` within `protected override async execute(ctx, name, input)`. Operations the driver can't serve must be disabled in `configs`, since both versions override `execute`.